# Self-test: raw responses in the Anthropic TypeScript SDK

**1. What does this snippet wait for?**

```typescript
const response = await client.messages
  .create({
    max_tokens: 1024,
    messages: [{ role: "user", content: "Hello, Claude" }],
    model: "claude-opus-5-6"
  })
  .asResponse();
console.log(response.headers.get("X-My-Header"));
console.log(response.statusText);
```

*Answer:* The headers of a successful response. `.asResponse()` resolves at that point with the raw `Response` from `fetch()` and leaves the body unread, which makes room for custom parsing or streaming logic.

**2. Why is `.asResponse()` available on that call?**

*Answer:* `client.messages.create()`, like most SDK methods, returns an `APIPromise`. That promise type offers `.asResponse()` and also `.withResponse()`, which supplies parsed data alongside the raw `Response`.

**3. The Claude API replies with an error status. Does `console.log(response.statusText)` run?**

*Answer:* No. Both raw-response methods throw an `APIError` on an error status, so execution leaves at the `await`.

**4. A teammate chains `.asResponse()` onto `client.messages.stream()`. What is wrong?**

*Answer:* The streaming helper's return value isn't an `APIPromise`, so the method can't be called there. The stream has its own `.withResponse()`, which is the way to read its response headers.

**5. How are headers read for `client.beta.messages.toolRunner()`?**

*Answer:* Through SDK middleware. This beta helper also doesn't return an `APIPromise`, which rules out `.asResponse()`.